**How to set up and start using the CockroachDB plugin for Claude Code**

*Step 1: Install the plugin.* One command adds the CockroachDB plugin to Claude Code.

```
claude plugin install cockroachdb
```

*Step 2: Set the connection details.* After installation, set five environment variables for the connection: `COCKROACHDB_HOST`, `COCKROACHDB_PORT`, `COCKROACHDB_USER`, `COCKROACHDB_PASSWORD` and `COCKROACHDB_DATABASE`.

*Step 3: Know which tools are available.* The plugin offers three core MCP (Model Context Protocol) tools, namely execute SQL, list schemas and list tables. Together they cover exploring how a database is structured, running queries and managing data, all from within the coding session.

*Step 4: Try a prompt.* The plugin's marketplace listing suggests several starting points:

- "List all tables in my database and describe their schemas"
- "Write an optimized query to find the top 10 customers by order volume"
- "Analyze the EXPLAIN plan for this slow query and suggest indexes"
- "Review my schema for write hotspot risks"
- "Help me plan a multi-region deployment for this cluster"

*Step 5: Understand the built-in checks.* The plugin includes safety hooks that act at two points. SQL is validated before it is executed, and SQL files are checked after they are edited. The listing gives the purpose of these hooks as preventing destructive operations and catching anti-patterns.